**Q: Before running the hillclimb report I was going to rename my `id` column to `prompt_id` in every results file. Necessary?**

Skip the rename if you use the built-in adapter. In the hillclimb eval tooling of the Claude API skill, the adapter is the stage that reads your run directory, and its `adapter.load()` function is forgiving about on-disk input. The case id, the value that identifies an eval case in `results.jsonl`, may be spelled `prompt_id`, `id` or `case_id`. Your existing `id` key is one of those three accepted spellings. This tolerance is a property of the built-in adapter, so a custom adapter that you write yourself has to handle whichever key your files use.